Six platforms each get a dedicated skill in one Claude marketplace plugin. Google Ads has `google-ads`, Meta Ads has `facebook-ads` and Microsoft Advertising has `microsoft-ads`. Google Merchant Center is handled by `google-merchant-center`, Google Analytics 4 by `google-analytics-4` and Google Search Console by `google-search-console`. These six make up the skill list of Windsor.ai for Shopping Feeds, which reaches the platforms through Windsor.ai.